The procurement manager at an online grocery is costing a shopping helper that runs Claude Opus 5.6 on Google Cloud. Shoppers should see meal suggestions appear sooner, so she copies $8 input and $40 output per million tokens into her sheet as the price of the speedier option.

That option is fast mode, which provides up to 2.5x higher output tokens per second. Whether her numbers are right depends on which of two separate offerings the grocery uses. On Claude Models on Google Cloud (Anthropic managed), Anthropic's fast mode prices for Claude Opus 5.6 apply, so $8 and $40 are correct. On Claude Models on Google Cloud (Google managed), a partner-operated platform where the cloud provider sends the invoice, Google Cloud sets fast mode prices, including the one for Claude Opus 5.6. In that case she takes the rate from Google Cloud's pricing page.